**Q: What kinds of agents would a developer realistically build with Claude Managed Agents on Amazon Bedrock?**

A: Anthropic describes Claude Managed Agents as ideal for long-running, complex work that spans many systems. For Claude Managed Agents for Amazon Bedrock, it names four kinds of work that developers can build agents to do:

- Modernizing legacy systems: rewriting codebases in a new language, refactoring logic or replacing outdated APIs.
- Protecting against threats: managing incidents, patching vulnerabilities and writing detection rules.
- Speeding up research: running experiments, analyzing the results and iterating until the target is reached.
- Running audits: gathering evidence, testing controls and reporting what needs to be fixed.